After a busy autumn, an electrician in Ohio is three months behind on his bookkeeping. Purchases sit unsorted, payments are not tied to the jobs they belong to, and he has not checked his records against what the bank shows.

The Intuit QuickBooks plugin for Claude, announced on December 7, 2026, is meant for catching up on books like his. It covers three tasks. He can categorize transactions, which handles the unsorted purchases. He can match transactions with invoices and bills, so that each payment is tied to its document. He can also reconcile his accounts with his bank statements. To begin, he adds the plugin from Plugins in Claude and connects his Intuit account. It is available in the US on every Claude plan, on web and desktop.